# Questions about startup in Claude Code 2.1.268

These answers describe what changed at launch time in Claude Code 2.1.268, released September 10, 2026.

**Why did my resumed conversation appear before my hooks finished?**
The release improved both ways of returning to earlier work:

```bash
claude --continue
claude --resume
```

The conversation was displayed immediately, without waiting for SessionStart hooks. The first message sent afterwards also stopped re-reading the whole transcript.

**The notice about MCP servers needing authentication did not come back. Are the servers signed in?**
Its absence does not show that. Version 2.1.268 changed the "N MCP servers need authentication" notice so that each server was announced once and not at every launch.

**How can I tell what part of MEMORY.md was left out?**
Read the truncation warning. From this version it gave two details: how many lines were cut, and where the cut started.

**My gateway printed a warning when it started. What triggered it?**
Gateways gained a startup warning for the case where `access_control.allow_cidrs` was empty. Check that value first.

**A warning about a public address showed up once and never again. Is that expected?**
Yes. It was added as a one-time warning, raised the first time a request arrived at the gateway from a public address. Later requests from public addresses did not repeat it, so silence afterwards says nothing about where traffic is coming from.